# Decision guide: turn plugins off for everyone, or stop only the Claude Code sync

Administrators of Claude Team and Enterprise organizations have two controls of very different reach. Choose by where plugins should stop.

**Plugins should stop syncing into Claude Code, but stay available elsewhere.** Use Claude Code managed settings, which hold an organization's policy for Claude Code, and set `syncClaudeAiPlugins` to `false`:

```json
{
  "syncClaudeAiPlugins": false
}
```

This ends the sync into both the Claude Code command line and the **Code** tab of Claude Desktop. Plugins remain on in claude.ai and Cowork.

**Plugins and skills should be off across the organization.** An Owner opens **Policy** in **Organization settings** and turns off the switch for plugins and skills. Look for **Policy** as a tab of **Plugins & skills** or **Skills** if either is listed, and as a page under **Library** otherwise. The same switch turns them back on.

The Policy switch goes much further than the sync setting. Among its effects:

* Cowork tasks on members' computers start without the skills synced from claude.ai and without plugins, even those a member added to Cowork personally.
* The command line stops loading plugins synced from members' claude.ai accounts.
* **Code** tab sessions lose the plugins and skills synced from the organization and members' accounts, although plugins a member installed with Claude Code on their own computer keep loading there.

**Weigh the risk of lost work.** With the Policy switch off, Claude Desktop may remove the synced plugins and skills it saved on members' computers, together with any changes members made to them. Removal can cover plugins the organization installs by default or requires, and plugins members installed or uploaded to their own accounts. Turning the switch back on downloads the plugins and skills again, but the changes don't return.